A chat interface that renders Claude's output as it arrives will hit a gap between the moment a search query is sent and the moment results appear. That gap is the normal pause in a streamed Messages API response while a web lookup executes. No separate channel is needed to follow the lookup, because its events are part of the stream that the client already reads. The feature behind this pattern is the web search tool, used in a request with streaming enabled.